The Plugins page in Claude is where you add individual financial services plugins once the Financial Services marketplace has been added. Find the financial services plugins there, select the financial analysis plugin, then select Add. Financial analysis comes first because it is the core plugin, providing shared tools and data connectors for all the others. Next, add whichever additional plugins your workflow needs. If a plugin has connectors, connect them when asked.